**Q: I assumed a short prompt like "Analyze Microsoft" would let Claude work out what matters by itself. Isn't shorter better?**

For financial analysis, that prompt is too vague. It could trigger retrieval of hundreds of data points across multiple years, which makes the relevant insights hard to pick out. Claude also can't tell whether you want valuation metrics, operational performance or competitive positioning.

A stronger version reads:

"Using Daloopa, retrieve Microsoft's (MSFT) revenue, operating margin, and free cash flow for Q1 2023 through Q4 2024, then calculate year-over-year growth rates."

That sentence names the data source (Daloopa, the integration focused on SEC filings and fundamentals), the ticker, the exact metrics, the time period and the calculation. Claude then knows what to retrieve and how to process it.